To route renewal reminders, a developer at a translation agency keeps a hand-edited spreadsheet of which colleague vouched for each Claude security setting. The developer's API access is a week old, while most of the sign-offs date from earlier.

The Compliance API's Security posture results endpoint can replace part of the spreadsheet for a Claude Enterprise organization. Its `attested_by` field holds the user ID of the person who made an attestation, the recorded statement about a control. Reading it takes a key with either:

- both `read:compliance_org_data` and `read:compliance_user_data`, or
- `read:org_audit`.

The user ID is readable even for attestations made before you had access. The field is there only where the endpoint returns it, and the response leaves out some attestations, so the reminder job needs a fallback recipient. A user ID is personal data, so tell the people who attest before collecting it.